Knitting patterns on a craft marketplace come with stitch charts saved as pictures, and some listings have a chart but a blank description. A developer building a pattern Q&A feature wants to pack each listing, chart included, into one citable unit for Claude.

The citable unit in the Claude Messages API is the `search_result` block, and it holds text only. Images and other media are not supported inside its `content` array. Each item there must be a text block with `type` set to `"text"` and a `text` value that is a non-empty string.

The converter therefore leaves chart images out of `content`, uses the written instructions, and skips or fills in listings whose text is blank:

```json
{
  "type": "search_result",
  "source": "kb://pattern-305",
  "title": "Cabled Beanie",
  "content": [{"type": "text", "text": "Cast on 96 stitches and join in the round."}],
  "citations": {"enabled": true}
}
```